**Q: I'm adding a lint step to our repo that checks Agent Skill names. Which rules should it enforce?**

The `name` field in the YAML frontmatter of `SKILL.md` has four constraints. It can be 64 characters at most. It may contain only lowercase letters, numbers and hyphens. It cannot include XML tags, and it cannot include reserved words.

For test cases, `invoice-parser-2` satisfies the character rule. `Invoice-Parser` fails on capital letters, `invoice_parser` fails on the underscore, and `invoice parser` fails on the space. A 65-character value fails on length even when every character is legal. The field is also required, so have the lint step flag a `SKILL.md` that omits `name`.